# Keeping or dropping Claude Desktop's policy on a gateway

Organizations that deliver `code` settings from a Claude apps gateway choose whether Code sessions in Claude Desktop on third-party (3P) retain Claude Desktop's policy values. Dropping them takes the value `"first-wins"`, and retaining them takes `"merge"`, which is also the default for a session that receives the gateway's `code` settings. Those settings are the administrator policy for the session, and the choice should be stated explicitly inside them instead of left to the default. The key that holds the value is `parentSettingsBehavior`.